Tom restores antique furniture and keeps his records in a spreadsheet, his email inbox and a folder of scanned invoices. He assumes an AI business helper is useless to him until he links it to accounting or sales software.

That assumption does not hold for Anthropic's Small Business plugin for Claude. Connectors, which link Claude to the tools a business uses, are never mandatory. Every one of the plugin's skills still works with no tools connected, drawing instead on a CSV export, a pasted email, an uploaded PDF or plain conversation. Tom can export his spreadsheet as a CSV, upload an invoice PDF and ask "Who owes me money?" In the words of the plugin's README, "Connectors make it deeper, never mandatory."